**Q: I just added the TXT record for MCP Registry DNS auth. How can I check it's live before running `mcp-publisher login dns`?**

Query the domain you will pass to `--domain`:

```bash
dig TXT example.com +short
# Expect a record like:
# "v=MCPv1; k=ed25519; p=CmELkdW27Q+pySZRD1ezkXAG/SbeDhGWAjtuKKMKixg="
```

If no MCPv1 record shows up, review the record name and value at your DNS provider. After correcting them, allow for DNS propagation and cached responses. One more query catches a misplaced record: when `dig TXT _mcp-auth.example.com +short` returns the proof record and `dig TXT example.com +short` does not, it is published at the wrong name. The official MCP Registry, currently in preview, needs it at the exact domain.